**Q: When I build the request after a tool call, I rewrite Claude's turn as a short text summary. Any reason not to?**

Yes. The follow-up Claude Messages API request needs Claude's turn as it arrived. Append two messages to `messages`, in this order. The first is an `assistant` message whose content is the response's `content`, unchanged, including its `tool_use` blocks and any `thinking` blocks. The second is a `user` message that holds one `tool_result` block for every `tool_use` block:

```json
{
  "role": "user",
  "content": [
    {
      "type": "tool_result",
      "tool_use_id": "toolu_01A09q90qw90lq917835lq9",
      "content": "15 degrees"
    }
  ]
}
```

The value of `tool_use_id` is the `id` of the call being answered. A summary would drop the block that this identifier points to.